**Q: Already have a guide for this practice area. What happens if I run `/legal-clinic:build-guide` again?**

A: You get a choice. When the build-guide skill in Anthropic's legal-clinic plugin (claude-for-legal repository) finds an existing file at `~/.claude/plugins/config/claude-for-legal/legal-clinic/guides/<practice-area>.md`, it tells the supervising attorney that a guide for that area already exists at that path. It then offers three options: (a) revise the guide section by section, (b) start fresh and overwrite it, or (c) see what is there first.